**Where the request runs decides how it authenticates**

Losing a resumption token or paying more than necessary are outcomes that some platform-specific rules prevent, so a developer who resumes Claude turns on a cloud platform should learn those rules before starting. Authentication there relies on the platform's own credentials. Against the Claude API directly, an interactive CLI sign-in can supply the access token, and it isn't the only credential available. These checks come before using Resumable Messages (beta), whether the application resumes by hand or the SDK resumes for it.